Ten minutes of clicking through one workspace's settings turned up nothing. The new operations hire at a wedding-planning marketplace inherited a note saying, "Update the defaults that future Claude workspaces have to follow," and she can't find the screen.

She is looking at the wrong level. The rule she needs is the Enterprise Frontier Safeguards (EFS) policy for new workspaces, which applies across the organization. EFS is in beta on Claude Platform. Setting the policy and changing it both follow the same path:

1. Open the Data retention page in the Claude Console, at `https://platform.claude.com/data-controls/retention`.
2. Select **Organization** at the top of the page.
3. Find **Policy for new workspaces**.

Her edits govern workspaces created afterward and leave existing ones as they are. If she plans to require a bucket or key, it must be added or registered first.